**Six internal APIs, one front door**

Kwame's team at a property management firm owns half a dozen in-house services: leases, maintenance tickets, inventory and more. He'd like Claude to query them from Slack through a single entry point rather than arranging access service by service.

The **Gateway** connection type in Claude Tag's Federated agent access is meant for this. A gateway is a service that Kwame's team runs. It verifies the short-lived identity token that Anthropic signs for Claude's agent identity, maps the agent to permissions, and forwards the request to the internal systems with credentials the team holds itself.

A sample gateway is available as a starting point:

```
https://github.com/anthropics/claude-tag-wif-gateway-sample
```

The gateway must check that each token's subject belongs to Kwame's organization. Anthropic doesn't review the gateway, so verifying it is his team's job.